**How long a rejected `context_management` stays out**

`context_management`, along with any other `anthropic-beta` value covered by Claude Code's retry by name, is dropped from the current conversation once a gateway's upstream rejects it. The omission holds until the conversation ends or Claude Code rebuilds its prompt, for example when the main conversation compacts. The scope widens if the error message opens with the API's own sentence for the rejection, such as `Unexpected value(s)`, or carries a `beta_header:` token. New conversations on the model the rejected request named then omit it too, including after `/clear`, until Claude Code exits.